**Q: What search optimization help does the draft-content skill include, and for which content?**

A: Its SEO (search engine optimization) guidance applies to blog posts, landing pages and other web-facing content. The draft-content skill, part of the marketing plugin in Anthropic's anthropics/knowledge-work-plugins repository, tells Claude to suggest a primary keyword based on the topic and to recommend four placements for it: the headline, the first paragraph, the subheadings and the meta description. Claude is also told to suggest internal and external linking opportunities, to recommend a meta description under 160 characters, and to note opportunities for image alt text.